`test-sweep.sh` is the test suite for the `owner-liveness-sweep` action in the anthropics/claude-plugins-community repository. It is hermetic, meaning that it uses no network: the `gh` command is shimmed through the PATH, and GraphQL responses come from fixtures. The suite is wired into validate-plugins.yml, where it sits alongside the suites of the bump action.